The SDK's final-message helper is the way to continue a Claude API conversation after streaming a thinking summary. A thinking block includes a signature in addition to the summary text, and in a stream that signature comes last. Building the final message with the helper keeps the signature. A loop that prints only `thinking_delta` and `text_delta` text, as in a Python request to `claude-opus-5-6` with `display` set to `"summarized"`, handles display but does not capture the signature.